**Q: A first-time caller wants a visit. I assume the booking skill in Appointment Booking for GoHighLevel only works for people who are already customers?**

It isn't limited that way. The `book-appointment` skill in MakeBox's Appointment Booking for GoHighLevel plugin books an appointment in a GoHighLevel calendar "for an existing or a new customer", so a first-time caller is covered as well as a returning one. In either case the booking is made after approval. The skill's description lists the kinds of wording it is meant for, including book, schedule, put in the calendar, make an appointment, sign up and add a visit.